# Anatomy of the prefix check's 400 message

The Claude API's prefix check error for preserved thinking has three parts: a position, a diagnosis and a suggested remedy.

```text
messages.1.content.0: Invalid `signature` in `thinking` block. The block is bound to a different conversation. Remove the block, or set `thinking.block_binding.prefix_mismatch_behavior` to "drop_block".
```

Here `messages.1.content.0` locates the thinking block that failed, meaning the content ahead of it no longer matches. The text can continue by naming what changed. Take the first suggestion with caution: deleting just the block it names isn't enough. The second, `"drop_block"`, needs the beta header `thinking-binding-controls-2026-08-01`. Models with preserved thinking, such as `claude-sonnet-5-6`, are the ones concerned.